# Describing a plugin eval case in `prompt.md`

The `claude plugin eval` command in Claude Code (v2.1.269 or later) scores a plugin against test cases. A case is a directory under the plugin's `evals/` folder, and it can be written as a `prompt.md` file whose body is the prompt and whose frontmatter configures the run.

The frontmatter has a closed vocabulary of fourteen keys: `schema_version`, `name`, `description`, `tags`, `plugins`, `runs`, `expected_outcome`, `model`, `max_turns`, `timeout_seconds`, `allowed_tools`, `disallowed_tools`, `append_system_prompt`, and `env`. Any other key is an error. Two of the fourteen, `description` and `expected_outcome`, are notes for people and have no effect at run time. `schema_version` is the case format version, and a `prompt.md` case receives `"1.1"` automatically, so authors rarely write it.

```markdown
---
name: changelog-basic
tags: [smoke, docs]
runs: 5
max_turns: 30
timeout_seconds: 600
---
Summarize the changes in this repository for a changelog.
```

**Identity.** `name` falls back to the directory name. The report keys on it, and `--case` globs are matched against it. `tags` starts as `[]` and feeds `--tag` filtering, where one matching tag is enough for the case to run.

**Repetition and model.** `runs` is the number of runs per arm (one side of the comparison between the plugin and a no-plugin baseline). It defaults to `3`, accepts 1 to 50, and yields to `--runs`. `model` picks the model for the agent under test, which otherwise uses the child session's default, and `--model` overrides it.

**Limits.** `max_turns` defaults to `10` with a ceiling of 200, and `timeout_seconds` limits each run's wall-clock time to `300` seconds by default and 3600 at most. A run that reaches the turn cap is recorded as a run error, which usually lowers the score, so the cap should be generous.